`GetSession` is the IAM action on Claude Platform on AWS for reading a session. It authorizes access to the session's metadata, its events and event stream (the conversation history), its resources, and its threads, including the events and stream of each thread. The managed policies `AnthropicReadOnlyAccess`, `AnthropicInferenceAccess` and `AnthropicLimitedAccess` include it through their `Get*` wildcards. `AnthropicSelfHostedEnvironmentAccess` grants it explicitly.